**Why a malformed Claude Desktop setting tightens restrictions**

A plugin-delivered tool turning `blocked`, or a built-in tool turning `ask`, together with a reported configuration error, was the result of an unrecognized tool-permission value: the most restrictive setting was applied. Other unreadable managed values behaved similarly. Extensions were disabled or had to be signed when `isDesktopExtensionEnabled` or `isDesktopExtensionSignatureRequired` could not be read, and Code sessions stayed limited to managed MCP servers when `managedMcpServers` could not. Restriction keys including `coworkTabEnabled`, `disableBundledSkills`, `builtinToolPolicy` and `disabledBuiltinTools` took their restrictive value. Such values had been ignored until this third-party (3P) change in Claude Desktop v1.40609.0 (2026-08-27).